The **Threads** tab of the Inspector side panel helps debug multiagent sessions in the Console session viewer for Claude Managed Agents. It lists status and context size for each thread, draws a context-size chart for the current thread, and lets you switch to another thread. The viewer's timeline minimap complements it by giving every thread in a multiagent session a lane of its own. Only Developers and Admins have access to the viewer.